Some learnings from a Claude Code session are meant for the whole team, while others are personal and local only. Team-shared context goes in `CLAUDE.md`, which is checked into git, and personal context goes in `.claude.local.md`, which is gitignored. Claude is instructed to pick between these two files for each addition when it runs `/revise-claude-md`, a slash command provided by the claude-md-management plugin in Anthropic's claude-plugins-official repository.